**Is HIPAA readiness basically ZDR with a contract attached?**

They are different arrangements. Zero data retention (ZDR) on the Claude API prevents customer prompts and responses from being stored at rest once the API response is returned, except where needed to comply with law or combat misuse. HIPAA readiness allows data to be retained, with safeguards that protect protected health information (PHI).

The features they cover differ too. Context editing, for instance, is ZDR eligible but not HIPAA eligible. HIPAA-ready API access is designed as an alternative to ZDR for organizations that handle PHI, so an organization with HIPAA readiness enabled doesn't need ZDR as well.